SEP-2567, titled "Sessionless MCP via Explicit State Handles", is a Standards Track proposal for the Model Context Protocol (MCP). Peter Alexander is both its author and its sponsor. It was created on 2026-03-11, and its pull request is #2567 in the modelcontextprotocol repository. The proposal has reached Final status, and its text is kept as a historical record of the design as it was accepted. Protocol changes made after finalization do not appear in it, so the authoritative requirements are found in the current MCP specification and its changelog.